**Claude GitHub App installation page**

The Claude GitHub App installation page on GitHub is where you arrange access to private repositories for Claude's GitHub integration. It gives you two options. You can grant access yourself, covering all of your repositories or only specific ones. Or, for a repository owned by a GitHub organization you don't administer, you can request access, and GitHub sends the organization's administrators an email notification.